# Self-Test: OpenTelemetry on Claude Platform

Try each question before reading its answer. SDK tracing refers to spans from the Anthropic SDK, and API tracing refers to spans from the Claude API.

**1. A colleague calls a single tool use "a trace." What is the correct term?**
It is a span. In OpenTelemetry, the vendor-neutral standard that most observability platforms support, a span is one step, such as a tool use or a model request. The trace is the full record of a request through the system.

**2. A team only wants token usage for its Message Batches API requests. Which kind of tracing provides it?**
Either kind. Message Batches API requests and token usage are captured by SDK tracing and by API tracing, as are Messages API requests and Sessions API requests.

**3. An application with SDK tracing alone shows its Sessions API requests but no Managed Agents turns. Is something broken?**
No. Managed Agents turns come from API tracing. Three other items do too: each model run within a request, server tools run by the API, and MCP connector tools run by the API.

**4. Why might a platform recognize Claude spans with no additional configuration?**
The Claude API and the Anthropic SDK take their span attributes from the GenAI semantic conventions. Platforms that support those conventions can identify the spans without extra setup.

**5. An engineer wants to monitor Cowork. Where should they look?**
They need the Cowork activity monitoring documentation, which covers OpenTelemetry for that product. Claude Code monitoring and Agent SDK observability are likewise separate from the tracing guide for the Claude API and Anthropic SDK.